An engineering manager is deciding whether a testing add-on for Claude covers his team's workflow. Before he recommends it, he wants to know exactly which pieces come with it.

The Qlane plugin for Claude, which its marketplace listing presents as AI QA that runs an app in a browser on every pull request, includes three components: `bugs`, `setup-env` and `test-local-changes`. Each one matches a different moment in the work. The `setup-env` component sets up Qlane testing for a repository. The `test-local-changes` component tests uncommitted local changes before a pull request is opened. The `bugs` component shows what Qlane found on a pull request or a recent test run. The manager can therefore map the plugin onto three stages: initial setup, checking before a pull request exists, and reviewing findings after a run.